**Q: Upgraded the Anthropic Python SDK from 0.x to v1. No errors anywhere, but our OpenTelemetry traces no longer show the SDK's HTTP calls. What happened?**

Version 1 of the SDK moved its HTTP layer from `httpx` to `httpx2`, an API-compatible fork. Tools that observe or stub traffic by patching `httpx` now patch a package the SDK doesn't use, so they can fail silently. That includes OpenTelemetry's `HTTPXClientInstrumentor`, Sentry's `httpx` integration, `respx`, `pytest-httpx` and `vcrpy`.

One call fixes all of them. Put it at the top of your application's entry point:

```python
import httpx2

httpx2.alias_httpx()
```

It makes `import httpx` resolve to `httpx2` for the whole process. It must run before anything imports `httpx`, or it raises a `RuntimeError`. It is meant for applications, and a library should never call it on behalf of its users.